To show a Claude reply as it arrives and then report how many output tokens it used, a Python program needs two things from one stream: the live text and the finished message. In the Claude API Python SDK, iterating `stream.text_stream` supplies the live text. Afterwards, still within the same `with` block, the complete message comes from `stream.get_final_message()`, and `final_message.usage.output_tokens` holds the count.

```python
with client.messages.stream(
    model="claude-opus-5-6",
    max_tokens=64000,
    messages=[{"role": "user", "content": "Write a story"}]
) as stream:
    for text in stream.text_stream:
        print(text, end="", flush=True)
    final_message = stream.get_final_message()
    print(final_message.usage.output_tokens)
```